**Briefing: what the Claude for Legal artifact gallery contains and who built for it**

*What happened.* Anthropic reported in its changelog that Claude for Legal now has a gallery of artifacts. Artifacts here are interactive tools, with trackers and dashboards given as examples, and they are aimed at specific legal tasks.

*Tools named for legal tasks.* Six artifacts are listed by name in the announcement. They are Tabular review, Regulatory horizon scan, Playbook deviation board, Matter board, Jurisdiction survey matrix and Cite check.

*Contributions from the legal industry.* The gallery has outside builders as well. Anthropic says that legal tech companies and law firms have built artifacts for it, and Harvey Intake is the one it names among these.

*Access to justice.* The gallery also holds artifacts for access to justice, and there are nine of them. Nonprofit and public interest organizations built five of the nine.

*Numbers and names to keep straight.*

| Group in the Claude for Legal gallery | What Anthropic's changelog reports |
|---|---|
| Artifacts listed for specific legal tasks | Six names, from Cite check to Tabular review |
| Artifacts from legal tech companies and law firms | Harvey Intake is included |
| Access-to-justice artifacts | Nine |
| Access-to-justice artifacts from nonprofit and public interest organizations | Five of the nine |